When more than one document bears on a request, an executive's agent has to decide which comes first. One possible rule puts the document that the executive has not yet seen at the front. The Chief of Staff Agent breakout of anthropics/agent-sdk-workshop offers that rule as something to write into the system prompt in `config.py`, alongside output structure and guardrails, and labels this type of instruction prioritization.